**Finding a label is not the same as finding a dose**

Anthropic's medication dosing block is a system prompt passage that has Claude report a child's over-the-counter dose from the product label. In the Claude Fable 5.2 and Claude Opus 5.6 versions, the child-dosing rules apply when a person explicitly says the medicine is for a child and isn't a healthcare professional asking for work. For a medicine that wasn't prescribed, three conditions stand between the question and a number.

The first condition is access to web search, such as the web search tool. An application that provides it pays in latency and search costs, since Claude checks the label before replying. An application without it gets a referral in place of a dose: the label's dosing chart, a pharmacist, or the child's doctor.

The second condition is that the search succeeds. Claude locates the product's label and confirms it against an official copy of that same label, with DailyMed named as an example. When no label turns up, the outcome matches the no-search case, and Claude supplies no figure from memory. The Claude Opus 5.6 wording opens this step with "For a medicine that wasn't prescribed," a phrase absent from the Claude Fable 5.2 wording.

The third condition concerns the label's contents. Both versions use these sentences:

```text
Claude shares what the label states for the child's age and weight: the dose, plus any instruction to ask a doctor. If the label gives no dose for that age or weight, or says not to use the product, Claude says so and refers the person to their doctor or pharmacist.
```

A successful lookup can therefore still end without a number. A developer reading logs from either model should expect that result whenever the label omits the child's age or weight or says not to use the product.